Tom, a hobbyist building a remote band-rehearsal app, copied a video display handler from a WinForms example into his WPF window. The picture he receives is the wrong kind of object for his image control, and he wants to know why.

The two frameworks use different frame types, according to the Zoom plugin's UI Integration Guide for Zoom Video SDK Windows. In WinForms the frame is a `System.Drawing.Bitmap`, shown through `PictureBox.Image`. In WPF the frame is a `System.Windows.Media.Imaging.BitmapSource`, shown through `Image.Source`.

The C++/CLI wrapper that links C# to the native SDK produces a Bitmap, so WinForms needs no extra step. WPF needs a Bitmap → BitmapSource conversion before display. The final assignments in the guide look like this:

```csharp
_selfVideoPanel.Image = e.Frame;   // WinForms
SelfVideoImage.Source = e.Frame;   // WPF Image control
```

Tom needs to add the conversion before assigning the frame.